**What was "hatching" on Pro, Max, and Ultra accounts through January 3**

Through January 3, holders of Pro, Max, and Ultra accounts had access to something that the claude.com changelog said was "now hatching" in Claude Code. Pro, Max, and Ultra are Claude plan names, and those three were the accounts listed in Anthropic's announcement. The feature offered during that window was Buddy, which users started with the `/buddy` command.